"My terminal isn't using the company's Bedrock setup," a data engineer named Tomasz tells the help desk. The company routes Bedrock traffic through its own address, and his computer's managed settings still set `AWS_ACCESS_KEY_ID`.

That pairing blocks the connection from the Enterprise Admin Console. Claude Code won't use the console connection when two conditions hold together: the base URL on the console's **Connection** page isn't the cloud provider's own service address, and the computer's managed settings set a cloud credential such as `AWS_ACCESS_KEY_ID` or `GOOGLE_APPLICATION_CREDENTIALS`. Tomasz can confirm it by running `/status` in Claude Code, which names the credential responsible.

Which addresses count as the provider's own matters here. A VPC endpoint does count, so it wouldn't trigger the problem. Microsoft Foundry is stricter: no base URL counts as Foundry's own service address, so any base URL entered there conflicts with a managed credential.